The iframe that hosts an MCP app widget, an interactive UI shown inline in chat, runs under two layers of restriction at once: an HTML `sandbox` attribute and a restrictive Content-Security-Policy (CSP). The `build-mcp-app` skill in Anthropic's `mcp-server-dev` plugin notes that the practical effect is that almost nothing external is allowed. Widgets should therefore be self-contained.